**Electron Meeting Embed: the first three steps**

The typical flow of Electron Meeting Embed, the Zoom plugin's use case for placing Zoom meetings in a desktop Electron app, opens with three steps. First, the backend signs a short-lived Meeting SDK JWT (JSON Web Token). Second, the Electron app initializes the SDK and authenticates. Third, the app joins or starts the meeting and binds controllers. The Zoom plugin is a partner-built Claude plugin in the anthropics/knowledge-work-plugins repository.